**Why a Claude prompt cache can write on every request and never hit**

When each Claude API request creates a new cache entry and none reads one, a possible cause is a marker sitting on content that changes every time, such as a timestamp or the user's arbitrary input. Such placement is safe, yet it produces no reads, because the write happens only at the marked block. Moving the marker ahead of the varying content, onto the last stable block, lets subsequent requests reuse one entry. Usually that single `cache_control` breakpoint closing the static content is all that prompt caching needs.